**During onboarding for Linked billing, do I tell Anthropic which customer organization to attach, or is that out of my hands?**

The customer chooses. In Linked billing (beta on the Claude API), the organization that gets linked is whichever Claude organization the customer selects while approving your OAuth app. Settle which user profile, your record for a customer, stands for which organization before linking your first customer. Ask customers how their teams use Claude organizations:

- If multiple teams work in one shared organization, a single profile covers them all.
- If every team has an organization of its own, use a separate profile per organization.

The mapping matters because, within one app, selecting an organization already linked to another of your profiles gets the approval refused with `user_profile_already_linked`.